**When to choose Enterprise-Managed Authorization**

Enterprise-Managed Authorization is the recommended Model Context Protocol (MCP) authorization extension for two scenarios: enterprise employees accessing MCP servers at work, and organization-wide enforcement of MCP access policy. It routes access through the organization's identity provider. Using it requires an MCP client with explicit support for the extension, which is never active by default.